A `TypeError` during a Claude Files API upload in PHP can come from handing over a bare file handle:

```php
// Fails with a TypeError
$client->files->upload(file: fopen('upload_me.txt', 'r'));
```

The Anthropic PHP SDK (version 0.43.0 or later, used without a beta header) allows only a `FileParam` or a string in that position. The fix is to import `Anthropic\Core\FileParam` and pass the handle through `FileParam::fromResource()`:

```php
$file = $client->files->upload(
    file: FileParam::fromResource(fopen('upload_me.txt', 'r'), contentType: 'text/plain'),
);
```